Most Claude Code settings in a Claude apps gateway policy depend on the client to honor them: `permissions`, `allowManagedPermissionRulesOnly`, `env`, `hooks`, and `managedMcpServers` are CLI-enforced. Model access is different, since the gateway also checks it on the server at `/v1/messages`, which defeats a modified client. That double-checked allowlist is `availableModels`, and pairing it with `enforceAvailableModels: true` keeps Default within the listed models.

```yaml
code:
  availableModels: [claude-sonnet-4-6, claude-haiku-4-5]
  enforceAvailableModels: true
```